Which versions exist for a given agent in Claude Managed Agents? Answering that from a script begins with the agent's ID. A line such as `FIRST_AGENT=$(ant beta:agents list --transform id --raw-output | head -1)` stores the first entry of the agent list in a shell variable, since those flags make the `ant` CLI print one bare ID per line. The stored value then goes to `--agent-id` on the command that does the listing, `ant beta:agents:versions list`:

```bash
ant beta:agents:versions list --agent-id "$FIRST_AGENT" --format jsonl
```